**The smallest valid body for registering a federation issuer**

Two values are enough to register an OIDC issuer for workload identity federation with the Claude API: the `iss` claim value to match, sent as `issuer_url`, and a slug identifier, sent as `name`.

```json
{
  "issuer_url": "https://token.actions.githubusercontent.com",
  "name": "github-actions"
}
```

Replay protection (`check_jti`), signing key retrieval (`jwks`) and the token lifetime limit (`max_jwt_lifetime_seconds`) can all be left out, as can the `anthropic-version` header. These rules describe the body of Create Federation Issuer, `POST /v1/organizations/federation_issuers`.